**"I never got your email"**

Kwame coaches a youth football club and invited a parent volunteer to the season schedule he built in Claude. Two days later she says nothing arrived. He assumes it's because she has never signed up for Claude.

A missing account isn't the reason. With email invitations for Claude artifacts (beta on Pro, Max, Ultra, Team, and Enterprise plans), a person can receive the invitation email without having a Claude account. There are three possible explanations for an email that didn't arrive: the person may have unsubscribed, an earlier email to that address may have bounced, or a daily sending limit may have been reached.

An account matters at the next step. To accept the invitation and open the artifact, the volunteer signs in to a Claude account, and Claude doesn't tell Kwame whether she has one.